If one colleague manages AWS and another manages Claude, setting up a customer-managed encryption key (CMEK) in AWS KMS means each passes the other one value. First, the AWS colleague needs the Anthropic organization ID in order to create the key. Then the Claude colleague needs an identifier for the finished key in order to add it. That identifier is the key ARN, visible on the key's page under **Customer managed keys** or returned by the AWS CLI as `KeyMetadata.Arn`.